A developer exploring Anthropic's skills for Claude can find a template, a specification and finished examples in one place. The skill template is in `./template`, and the Agent Skills specification is in `./spec`. Examples covering Creative & Design, Development & Technical, Enterprise & Communication, and Document Skills are in `./skills`. These three directories make up the layout that the README of the GitHub repository anthropics/skills describes.